An escape-room owner's nephew is writing a clue generator. He deployed Claude Opus 5.6 in Microsoft Foundry, accepted the defaults, and now wonders what string tells the API which model to call.

Requests to Claude in Microsoft Foundry identify a deployment by its name. By default that name is the model ID, so his deployment is called `claude-opus-5-6`. With Anthropic's Python SDK and an existing `AnthropicFoundry` client, the name goes in `model`:

```python
message = client.messages.create(
    model="claude-opus-5-6",  # deployment name
    max_tokens=1024,
    messages=[{"role": "user", "content": "Write a riddle whose answer is a compass."}],
)
print(message.content)
```

In C# and Go, the field is spelled `Model`. The match between name and model ID is only a default: a deployment given a custom name in the Foundry portal must be called by that custom name.